**Questions and answers on the lemlist plugin's tools**

*What does the lemlist plugin let a user do?*
Its listing in the Claude marketplace says that users can manage lemlist campaigns, search leads and analyze performance, "all through natural conversation."

*How many tools does the listing name?*
It names ten tools. They are `create_campaign_with_sequence`, `get_campaign_details`, `get_campaign_sequences`, `get_inbox_conversations`, `get_lemleads_filters`, `get_settings`, `lemleads_search`, `load_skill`, `push_leads_to_contacts` and `search_help_center`.

*Which of them relate to campaigns?*
Three tools do. A reader looking for the campaign side of the lemlist plugin will find `create_campaign_with_sequence` alongside `get_campaign_details` and `get_campaign_sequences`.

*Which of them relate to leads?*
Leads are also covered by three tools. These are `lemleads_search`, `get_lemleads_filters` and `push_leads_to_contacts`, and the first two share the term "lemleads" in their names.

*What remains once the campaign and lead tools are set aside?*
Four of the ten are left: `get_inbox_conversations`, `get_settings`, `load_skill` and `search_help_center`. Together with the three campaign-related tools and the three lead-related tools, they complete the lemlist plugin's list of ten in the Claude marketplace.